**Q: What fields do I get on each row from `anthropic_effective_spend_limits`, and what time windows can a row cover?**

Every entry in the `items` list of this Anthropic Terraform provider data source has nine read-only attributes: `actor`, `amount`, `auto_raise`, `currency`, `period`, `period_to_date_spend`, `scope`, `source` and `spend_limit_id`. The time window is in `period`, which names the period that the row's effective limit and spend are reported for. Its available values are "daily", "monthly" and "weekly". Five of the attributes are plain strings (`amount`, `currency`, `period`, `period_to_date_spend` and `spend_limit_id`), while `actor`, `auto_raise`, `scope` and `source` are nested attributes.